A robotics lab keeps its Claude Code plugins in a repository that also links a very large simulation-assets repository as a git submodule. One graduate student finds that adding the lab's plugin marketplace runs too long and times out, while her labmate's clone finishes without trouble.

Their Claude Code versions are worth comparing. In Claude Code v2.1.295 or later, cloning a marketplace repository fetches only the git submodules that hold plugin files. Versions before v2.1.295 fetch every submodule, including nested ones, and a large submodule can push Claude Code past the clone timeout.

If the student is on an earlier version, moving to v2.1.295 or later leaves the assets behind, as long as they hold no plugin files. Claude Code still fetches every submodule in cases where it can't tell which ones hold plugin files.